Claude Fable 5.2 targets work that demands hard reasoning or stretches over a long agentic run. Typical uses are agent sessions that continue for hours, deep research carried out in multiple steps, and analysis taken all the way to a finished document, spreadsheet, or deck. Its base price is $8 per million input tokens and $40 per million output tokens, double the $4 and $20 charged for Claude Opus 5.6.